The Trello connector for Claude provides 15 tools, according to its listing in the Claude marketplace. They fall into three groups. Eight are read tools, whose names begin with `trelloRead`, such as `trelloReadBoard`. One is a search tool, named `trelloSearch`. The remaining six are write tools, whose names begin with `trelloWrite`, such as `trelloWriteCard`.